**If I only need total cost basis and realized P&L from the TRES Finance `assetBalance` query, I think I can skip the nested object and read top-level fields. Is that so?**

Yes. The tres-cost-basis skill in the TRES Finance plugin for Claude Code describes two top-level shortcuts on each `assetBalance` row. `assetFifoCostBasis` gives the total cost basis for that asset-wallet pair, and `totalProfitLoss` gives the total realized profit and loss. The nested `costBasis` object is where the full detail sits, including cost of goods sold, proceeds and the short-term and long-term split of gains. That nested object is null when cost basis has not been calculated.